**Q: Is there a checklist for stale or conflicting instructions in a Claude API prompt, or is it all judgment?**

There's a reference. The `/claude-api prompt-audit` subcommand includes pattern tables and a keep list, and together they are the standard for spotting instructions that are dated, repeated or contradict each other. You don't need the whole subcommand to benefit from them. They can be applied read-only, skipping its billed checks, its full report and its diff. `/claude-api latency-optimize` uses them that way when you ask whether a prompt can be shorter or cleaner and the prompt text is the lever: it reads, asks nothing, and folds the findings briefly into its answer.